# Code review: a thinking-off helper for a multi-turn Claude assistant

**Change under review (Python SDK, Messages API).** The author wants to call this helper at any moment in a conversation, including in the middle of a tool loop, the cycle in which Claude calls tools and receives their results within one turn.

```python
def fast_reply(client, model_id, messages):
    return client.messages.create(
        model=model_id,
        max_tokens=1024,
        thinking={"type": "disabled"},
        messages=messages,
    )
```

**Comment 1: the value is hardcoded.** `disabled` suits Claude Haiku 5.5, but Claude Sonnet 5.5 expects `between_tools`, and an unsupported value earns a 400. Please query the Models API first:

```python
def thinking_off_value(client, model_id):
    model = client.models.retrieve(model_id)
    if model.capabilities:
        types = model.capabilities.thinking.types
        if types.disabled.supported:
            return "disabled"
        if types.between_tools.supported:
            return "between_tools"
    return None
```

On `None`, don't try to turn thinking off.

**Comment 2: timing.** A switch of `thinking.type` belongs between turns. Please don't make it while a tool loop is running.

**Comment 3: the saving is smaller than the description claims.** After the switch, cached messages miss. Thinking blocks retained from previous turns also continue to count as billed input.

**Comment 4: feature conflicts.** Callers that use thinking block clearing, or the `block_binding` field of preserved thinking, can't share this path. Either one yields a 400 error once thinking is off.

**Comment 5: tool tests are missing.** Without thinking, models like Claude Haiku 5.5 may skip a required tool call or emit it as ordinary text. Add cases for both before merging.